**Q: To adopt adaptive thinking in the Claude API, do I just rename `"enabled"` to `"adaptive"` and leave my budget in place?**

The rename is only one of three changes, and the budget has to go. To move a Messages API request off extended thinking, the deprecated mode with a per-request token budget:

1. Remove `budget_tokens`.
2. Set the `thinking` type to `"adaptive"`.
3. Pick an effort level, which becomes your control over depth and cost.

In Python, the `thinking` argument changes like this:

```python
# Before
thinking={"type": "enabled", "budget_tokens": 10000}

# After
thinking={"type": "adaptive"}
```

Some behavior differs after the move, so check your results again. The change is needed before targeting Claude 4.7 or later, since those models reject the old form with a 400 error.